A developer building a travel-planning chat app on Claude Managed Agents notices that users stare at an empty bubble for a long stretch, and then a whole itinerary appears at once. She wants the words to show up as they are written.

The pause comes from the default behavior. The agent's response text reaches the session event stream as buffered `agent.message` events, and each one is sent only after the model request that produced it has completed.

Event deltas, a beta feature of Managed Agents, solve this. They deliver text fragments while the model is still generating, so the app can draw a live preview. She opts in by adding a query parameter to the stream she already reads:

```text
GET /v1/sessions/{session_id}/events/stream?event_deltas[]=agent.message
```

The buffered `agent.message` still arrives afterward, and the app replaces the preview with it.